**Q: I show an "Always allow" button on every tool approval in my Claude Agent SDK app. That's fine for all requests, right?**

Not for all of them. In TypeScript, the options object passed as the third argument to the `canUseTool` permission callback can carry `suppressAlwaysAllowRule: true`. This hint marks a request for which your application should skip the always-allow choice, so leave the button out of that prompt and offer only a one-time approval or a denial.

The hint requires Agent SDK v0.3.268 or later. It is also specific to TypeScript: the `context` argument that Python's `can_use_tool` callback receives doesn't carry it. For requests without the hint, always-allow works by echoing an entry from `suggestions` back in the allow result's `updatedPermissions`.